`BetaClaudeTagBundleRepositories` is the object returned by Update Bundle Repositories, a beta Claude API endpoint. It describes the GitHub repositories that a Claude Tag Bundle grants Claude write access or read-only access to. An example 200 response holds four fields: `bundle_id`, `read_only_repositories`, `repositories` and `type`, the last with the value `bundle_repositories`.

```json
{
  "bundle_id": "capp_011CZkZjLP1cWxj5EtMmdgbq",
  "read_only_repositories": [
    "acme/docs"
  ],
  "repositories": [
    "acme/api",
    "acme-labs/*"
  ],
  "type": "bundle_repositories"
}
```